**Trying a prompt on Bedrock without writing signing flags**

To try a prompt against Claude Opus 5.6 on Amazon Bedrock, you can let Anthropic's command-line tool handle the signature. It signs with the default AWS credential chain, the exception being a shell where `AWS_BEARER_TOKEN_BEDROCK` is set. Confirm first that your account meets this model's data retention requirement and that overriding settings such as `ANTHROPIC_API_KEY` are unset.

```bash
ANTHROPIC_BEDROCK_REGION=us-west-2 ant messages create \
  --model global.anthropic.claude-opus-5-6 \
  --max-tokens 1024 \
  --message '{role: user, content: "Explain DNS in two sentences."}'
```

The tool is the latest version of `ant`, and the subcommand is `ant messages create`.